**Will a Managed Agents session keep working past a refused turn?**

*Hi! I'm designing a progress UI for long Managed Agents jobs. If Claude's response gets blocked by a safety check, does the agent carry on with the same turn in the background?*

No, that turn is over. In Managed Agents, refusal behavior is always on: a refused turn ends and the session goes idle. Your UI learns this from a `session.status_idle` event in the session's stream.

On that event, inspect two fields. If `stop_details.type` or `stop_reason.type` is `"refusal"`, show the turn as refused. Read both, because a refused turn can carry `stop_reason.type` `"end_turn"` and can also have a `null` `stop_details`. Streaming refusals in Managed Agents are in beta on the Claude API and Claude Platform on AWS, for all models.